**I destroyed an `anthropic_federation_rule_workspace`, yet the federation rule is still enabled in that workspace. Bug?**

Check `applies_to_all_workspaces` on the rule, because this is expected when it is `true`. In the Anthropic Terraform provider, an `anthropic_federation_rule` is enabled in one workspace by its own `workspace_id`, and each `anthropic_federation_rule_workspace` resource adds one further workspace.

With `applies_to_all_workspaces = true`, however, the rule is enabled in every workspace regardless of what its `workspace_ids` list contains. Adding or destroying an `anthropic_federation_rule_workspace` in that state changes the list and nothing else. To make the list take effect, set `applies_to_all_workspaces` to `false` and set the rule's own `workspace_id` in a single apply.